Reclaiming disk on a Docker host is a real need for self-hosted Claude Managed Agents on Docker Compose, since session volumes have no size limit. One shortcut is forbidden, though. Sessions that are still live but resting between turns would have their files deleted by it. The command to keep off that host, even when space is low, is `docker volume prune --all`.